**A developer writes:** My tutoring app on Amazon Bedrock (`bedrock-runtime`) should give Claude new instructions when a student moves to the next unit. Surely every current Claude model accepts a system message in the middle of the conversation?

**An expert answers:** Not every model does. Mid-conversation system messages, meaning system instructions added partway through a conversation, work on `bedrock-runtime` through the InvokeModel API and on select models only. Claude Sonnet 5 is one model that doesn't have the feature. Look up your model in the Amazon Bedrock (`bedrock-runtime`) entry of the feature's availability list. If it's absent, you have two options: migrate to a model that supports the feature, or put your instructions in the top-level `system` field.